For a company town hall archive, a media technician wants smooth moving pictures of whoever is talking at the moment, at ordinary high definition. The Zoom plugin, a partner-built Claude plugin in Anthropic's knowledge-work-plugins repository, shows matching settings in the `video` block of its example complete RTMS `mediaParams` configuration:

```javascript
video: {
  codec: 7,         // H.264
  resolution: 2,    // HD 720p
  fps: 25,
  data_opt: 3       // Single active speaker
}
```

Codec 7 is H.264, resolution 2 is HD 720p, and `data_opt: 3` selects the single active speaker. The codec follows from the frame rate: the plugin's rule is JPG or PNG when fps is 5 or lower and H.264 when fps is above 5, so 25 frames per second calls for H.264. Shared screens are not part of this block and are configured under `deskshare`.